RSVPify's connector for Claude can manage an event's guest list. The example prompt on its Claude marketplace listing combines three steps: "Import the attached CSV of 972 guests into the Leadership Summit event. Tag anyone from Acme's exec team as VIP and seat them at the head table." The request covers importing guests from a file, tagging a company's executives and assigning their seating.